**The 24-hour clock on a batch resumption token**

A resumption token, issued under the Claude API's Resumable Messages beta to continue a paused turn, lasts 24 hours. The count starts when the token's own response completes, not when the surrounding Message Batch ends. A token taken from batch results can therefore expire soon after the batch is over. The validity requirement is narrow: the token must still be valid at the moment the new batch is created.